Priya runs developer tooling for a payments team that installed a plugin from the official Claude Code marketplace. The plugin's hooks, which run at set points in a session, check code as people work. Her manager asks how often the checks find something and how long they take, and so far Priya has collected answers by asking engineers in chat.

Claude Code can send those numbers to her own observability stack through OpenTelemetry. The event is `claude_code.hook_plugin_metrics`, with `event.name` set to `"hook_plugin_metrics"`. It is logged when a hook from an official-marketplace plugin emits per-invocation metrics, and it is meant for monitoring plugin behavior such as finding rates, costs, and durations. Events are exported through the logs/events protocol, so Priya turns on telemetry and a logs exporter, alongside her OTLP protocol and endpoint settings:

```bash
export CLAUDE_CODE_ENABLE_TELEMETRY=1
export OTEL_LOGS_EXPORTER=otlp
```